**Q: I look after the infrastructure bill for our MCP servers. Does the Multi Round-Trip Requests proposal have anything to do with cost, or is it just protocol tidying?**

Lower cost is one of its stated aims. SEP-2322 (Multi Round-Trip Requests), the Model Context Protocol proposal created on 2026-02-03, sets out to significantly reduce the cost of operating MCP servers at scale in the common case. The saving comes from infrastructure that is no longer required. When a server needs more input from the client partway through a request, such as an elicitation during a tool call, the design needs neither a storage layer shared across server instances nor stateful load balancing. Note the qualifier: the claim covers the common case, not every deployment.